**Proposer/analyzer working artifacts**

The proposer/analyzer is the part of an eval hill-climbing loop that reads failures of a Claude-powered app and proposes changes. When it runs as its own long-lived session, it has working artifacts: the traces and scores it was handed, and its rationale for each change. These belong under the flow directory, alongside the rest of the loop's state. Stored there, they let an interrupted loop reconstruct the proposer itself and not only the scores.